A product designer says one of his plugins vanished when Claude Desktop moved from the cloud provider to Claude Enterprise, yet IT's report marks him as done. The administrator had been reading only the `state` field.

She should also read `gaps` in his entry of `history-import-status.json`, the status file from Claude Desktop 4.16336.0 and later. It names steps that found something but couldn't migrate all of it, such as a plugin that Claude couldn't install, or local MCP servers left for **Settings > Privacy > Import**. A `complete` entry may still have gaps. The value `memory` means that some memory remains only in the data of Claude (third-party), the cloud provider app.

If the designer later adds leftover items through **Import**, the step stays listed in `gaps`. A `null` value shows that an earlier release began this entry's migration and recorded no gaps.